**Am I right that converting `diagnostics` to a tool in the single-agent-loop-kit support desk didn't touch the subagent's own prompt or delete the old way of calling it?**

That's right on both counts. In the v1 change of the as-tool example run, `app/prompts/diagnostics.md`, the diagnostics subagent's own prompt, was left unchanged. The old delegate route, through which the router had handed work to diagnostics as a specialist, still worked in code and stayed intact on `main`. The edits were made on the branch `as-tool-diagnostics` and went into `app/orchestrator.py`, `app/subagents.py`, `app/prompts/router.md` and the test file `tests/test_diagnose_device.py`.